`claude_agent_sdk`, the Python Agent SDK package, supplies six names that a todo progress tracker imports: `query`, `ClaudeAgentOptions`, `AssistantMessage`, `UserMessage`, `ToolUseBlock` and `ToolResultBlock`. The `query` function yields the session's messages, which the tracker consumes with `async for`, and `asyncio.run(main())` starts the program.

```python
import asyncio

from claude_agent_sdk import (
    query,
    ClaudeAgentOptions,
    AssistantMessage,
    UserMessage,
    ToolUseBlock,
    ToolResultBlock,
)


async def main():
    async for message in query(
        prompt="Build a complete authentication system with todos",
        options=ClaudeAgentOptions(env={"CLAUDE_CODE_ENABLE_TODO_TOOLS": "1"}),
    ):
        print(message)


asyncio.run(main())
```

The `env` entry opts in to the task-tracking tools on models that lack them by default.